**Going from read-only to full reviewer in our EFS bucket: what gets added?**

*My IAM policy already reads Transcripts and Safety Cases.*

Two optional sets of permissions sit on top of basic read access to an Enterprise Frontier Safeguards (EFS, beta) customer-owned S3 bucket.

For earlier versions of a file, allow `s3:GetObjectVersion` and `s3:ListBucketVersions`. Limit them as you limit reads, to `transcripts/`, `review-cases/`, `review-responses/`, `review-summaries/` and `review-notices/`.

For writing responses, allow `s3:PutObject` on `review-responses/*` and `kms:GenerateDataKey` on the bucket's key.

When uploading, leave the bucket's default encryption in place. A response encrypted under some other KMS key is one that Anthropic can't read.